# Request recipes for the local session messages endpoint

These cURL commands fetch transcripts of sessions on users' machines from the Compliance API. They need a Claude Enterprise organization and a Compliance Access Key with the `read:compliance_user_data` scope. Coverage of some products is in beta.

**Longer tool results.** Tool inputs and tool results are each capped at 10,000 bytes by default. Setting `tool_result_max_bytes` to `-1` returns results up to the server maximum, about 1 MiB for each string. Larger numbers are clamped to that maximum, and `0` returns 400 Bad Request.

```bash
curl --fail-with-body -sS -G \
  "https://api.anthropic.com/v1/compliance/apps/sessions/local/$SESSION_ID/messages" \
  -H "x-api-key: $ANTHROPIC_COMPLIANCE_ACCESS_KEY" \
  -H "anthropic-version: 2026-10-21" \
  --data-urlencode "tool_result_max_bytes=-1"
```

**A Claude Science session.** Raise the input cap, `tool_use_input_max_bytes`. Claude Science calls connectors (MCP servers) from code in its `repl` tool's input, and the default cap can cut long code before the connector call appears. The connector's output shows in the matching `tool_result` only if the code printed it.

```bash
curl --fail-with-body -sS -G \
  "https://api.anthropic.com/v1/compliance/apps/sessions/local/$SESSION_ID/messages" \
  -H "x-api-key: $ANTHROPIC_COMPLIANCE_ACCESS_KEY" \
  -H "anthropic-version: 2026-10-21" \
  --data-urlencode "tool_use_input_max_bytes=-1"
```

**A very large session after `order=desc` failed.** If a newest-first request returns a 400 saying the page is too large to read, do not repeat it. Begin again from the first page, oldest first, by sending neither `order` nor `page`, and allow the request at least 5 minutes.

```bash
curl --fail-with-body -sS --max-time 300 \
  "https://api.anthropic.com/v1/compliance/apps/sessions/local/$SESSION_ID/messages" \
  -H "x-api-key: $ANTHROPIC_COMPLIANCE_ACCESS_KEY" \
  -H "anthropic-version: 2026-10-21"
```

This fallback is not guaranteed to work, because an oldest-first page can return the same error.